Python code can hold a multi-turn conversation with Claude, uploading only the latest message after turn one, without writing a `thread` field or a beta header itself:

```python
client = anthropic.Anthropic()

thread = client.beta.messages.thread(
    model="claude-sonnet-5-6",
    max_tokens=1024,
    cache_control={"type": "ephemeral"},
    system="You are a librarian.",
)
thread.send({"role": "user", "content": "Suggest a novel."})  # creates
thread.send({"role": "user", "content": "Something shorter?"})  # continues
```

Building the object makes no API call; requests begin at the first `send`, which carries the full conversation. The object is the SDK helper for message threads (beta, Messages API), returned by `client.beta.messages.thread(...)` from ordinary Messages request fields.